Title VII retaliation is templated in the claim-chart skill of Anthropic's claude-for-legal repository on two decisions: *Burlington N. & S. F. R. Co. v. White*, 548 U.S. 53 (2006), and *University of Texas Southwestern Med. Ctr. v. Nassar*, 570 U.S. 338 (2013). The three prima facie elements are protected activity (opposing discrimination or participating in a proceeding), a materially adverse action that would dissuade a reasonable employee from engaging in protected activity, and a but-for causal connection between the activity and the action. The list is a baseline, not controlling law.